Real estate agents who keep their agenda, properties, contacts, tasks and messages in the Omnicasa CRM can work with those records from inside Claude. Access runs through the user's own Omnicasa account, which they use to sign in. The Claude marketplace listing that makes this possible is a plugin named simply Omnicasa.